Marta runs IT for a logistics firm whose dispatchers have never touched an AWS command line. She wants them to sign in to AWS from inside Claude Desktop, and she has already entered the start URL, the region and the 12-digit account ID. What she still has to tell the app is which set of permissions the dispatchers should receive in that account.

In Claude Desktop on 3P with Amazon Bedrock, that value goes in `inferenceBedrockSsoRoleName`, shown as **AWS SSO role name** in the configuration window. It is a string, available since version 1.6259.0. It names the IAM Identity Center permission set that lets users run Claude in the account given by `inferenceBedrockSsoAccountId`. Marta called her permission set `BedrockInference`, so she enters exactly that name. The key is one of the four `inferenceBedrockSso*` keys that in-app AWS sign-in uses together.